A distractor (a wrong answer choice) invented after the question stem was written "comes out merely wrong rather than plausible" and discriminates nothing. To avoid that, Anthropic's `k12-check-for-understanding` skill reverses the order: Claude first takes the errors prioritized in `references/learning-commons-kg.md`, marks each as a prerequisite gap or on-grade, and notes what the stem must include for a student making that error to reveal it. Only then are items drafted. This table stays internal and is left out of both files Claude produces.